The ledger file in openshell-policy, a Claude Managed Agents reference on NVIDIA OpenShell, is where stops live, and a stop is only as good as that file. Every `agentpolicy` command therefore refuses to run without a config file, since defaults would place the stop in a ledger that no dispatcher reads, and `stop`, `resume` and `status` print the ledger's path. A missing ledger reads as "nothing is stopped", because a new host looks the same, so the file must never be rotated or moved. ARCHITECTURE.md lists the real fix as an open point: a separate store for stops that fails closed once it has existed.